Write grants for Claude Enterprise connectors should get a different level of sign-off than read access. A write grant lets Claude, acting as the member, change or overwrite information in the connected application, whereas read access only lets Claude see it. One approach to consider is having the organization's named data-risk owner approve write grants, so that the risk is managed by the person who owns it.